`onStartSend` and `onMicStartSend` are where the Zoom plugin's virtual camera and virtual microphone examples for the Windows Meeting SDK begin sending, each by launching a separate detached thread. The matching stop callbacks, `onStopSend` and `onMicStopSend`, set a `running_` flag to false. The send loop also checks the stored sender pointer and ends once it is null.

```cpp
void onStartSend() override {
    std::thread([this]() { PlayVideo(); }).detach();
}

void onStopSend() override {
    running_ = false;
}

// loop condition inside PlayVideo():
// while (running_ && video_sender_)
```